Advisory and mandatory refreshes differ in how the Anthropic SDK treats failure when renewing a cached Workload Identity Federation token for the Claude API. The advisory refresh runs 120 seconds before expiry. If the token endpoint is unreachable then, the SDK keeps serving the cached token, which remains valid for roughly 90 more seconds. The mandatory refresh runs 30 seconds before expiry, and a failed exchange there produces an error because the cached token is too near expiry to be safe.